**HTTP `402` from an LLM gateway to Claude Desktop**

HTTP `402` is the status code that an LLM gateway returns when it blocks a Claude Desktop user at a spend limit and wants its own message shown. The response carries a Messages API error body: the outer `type` is `error`, the inner `type` is `billing_error`, and `message` holds the text for the user.

```json
{
  "type": "error",
  "error": {
    "type": "billing_error",
    "message": "You reached your monthly spend limit of $500. Ask your manager for an increase."
  }
}
```